A designer and an IT technician have worked out in a chat thread that she needs a second monitor, which requires the equipment owner's approval. Usually the technician, Kofi, would copy the thread into the ticketing tool himself, pick the assignee, and paste in the details.

Claude Tag can turn the thread into a ticket. Claude files the request under its own name and assigns it to the owner, who then approves it or not. There is one condition: the ticketing tool must be connected to this channel with write access. Kofi checks that the IT help channel's connection to the ticketing tool allows writing. With that in place, the monitor request reaches the owner as a ticket filed by Claude, and Kofi no longer has to retype it.